Turning a plain-language description, a PDD or an SDD (the last two being design documents) into an Automation Anywhere solution is the task of a single skill in a Claude marketplace plugin. The solution is created directly in Control Room through its API. In the Automation Anywhere Code plugin, the skill that does this is named `build`.